# How to amend MCP governance under SEP-2085

These steps describe the amendment procedure for the governance structure of the Model Context Protocol (MCP) project. They come from SEP-2085, "Governance Succession and Amendment Procedures", a Process SEP created on 2025-12-05, with David Soria Parra as both author and sponsor (PR #2085). Two governance roles take part: Lead Maintainers propose, and Core Maintainers vote.

1. **Confirm who is proposing.** Only a Lead Maintainer may put forward an amendment to the governance structure.
2. **Put the proposal in writing.** The submission needs a clear rationale for the change.
3. **Spell out the modification.** Include specific language that describes how existing governance provisions would be altered.
4. **Leave time for comment.** At least five days must pass before voting. This period gives affected parties the chance to review the proposal and offer input ahead of the decision.
5. **Hold a recorded vote of the Core Maintainers.** Recording the vote makes the decision transparent, which supports accountability and leaves a historical record of governance decisions.
6. **Count against the full group.** The amendment takes effect only when a two-thirds (2/3) majority of all Core Maintainers approves it.

Five days is a minimum, so a vote cannot be held sooner than that.

One caution applies when relying on these steps. SEP-2085 has Final status and is preserved to show the design as accepted. Anything changed after finalization does not appear in it, and the current MCP specification and its changelog are the authoritative reference.